In the Anthropic Rust SDK, `download(file_id)` on the Files API client `client.files()` is the first of two steps for retrieving a file that Claude created. It fetches the file by its ID. The second step, `save_to(path)`, is chained onto the result and writes the file to disk.

```rust
client.files().download(file_id).await?.save_to(path).await?
```

Each step is awaited and can fail, which is why `.await?` appears twice. Note that `save_to` overwrites `path`, so pick that location yourself instead of using the file's own name.